Removing an RBAC Group from the command line takes a URL ending in the group's ID, the `-X DELETE` method, and a key sent as a Bearer token through the `Authorization` header. The sample below also sets the optional `anthropic-version` header:

```bash
curl https://api.anthropic.com/v1/organizations/rbac_groups/$RBAC_GROUP_ID -X DELETE -H 'anthropic-version: 2026-10-21' -H "Authorization: Bearer $ANTHROPIC_API_KEY"
```

This curl command reaches Delete RBAC Group, a beta Claude API endpoint limited to Claude Enterprise organizations. Groups with source type `"scim"`, which an identity provider provisions, stay undeletable by API while a directory is connected.